**Q: I'm new to the email-agent demo and want to write a little script that tidies up incoming mail. What can it actually do to a message? Archive it, star it, tag it?**

All three. In the email-agent demo (anthropics/claude-agent-sdk-demos), such a script is called a listener, and its handler receives a `ListenerContext`. The demo's UI State and Components Specification shows these existing TypeScript email methods on that context:

```typescript
archiveEmail: (emailId: string) => Promise<void>;
starEmail: (emailId: string) => Promise<void>;
unstarEmail: (emailId: string) => Promise<void>;
markAsRead: (emailId: string) => Promise<void>;
markAsUnread: (emailId: string) => Promise<void>;
addLabel: (emailId: string, label: string) => Promise<void>;
removeLabel: (emailId: string, label: string) => Promise<void>;
```

Five of them need only the email's ID, while the two label methods also take the label text. Every one returns `Promise<void>`, so you `await` it and get no value back.